The Claude Agent SDK involves data collection: Anthropic collects feedback when a developer uses it. "Feedback" here covers three things, namely usage data (code acceptance or rejections, for example), the associated conversation data, and user feedback submitted through the `/bug` command. Anthropic explains how it uses the data in its data usage policies at https://docs.anthropic.com/en/docs/claude-code/data-usage.